**I expected a flag: we detoured to another Claude model with a different `system`, came back, and `prefix_diff.py` passed it. Is the script broken?**

It is working as intended if two conditions held. The detour went through a model that doesn't run the prefix check (the Claude API's test that the conversation before a thinking block is unchanged), which the script recognizes by its Claude API ID. And the return request undid the change you had made to `system` or `tools`. That round trip passes. Outside this case, the script doesn't know which models read each other's blocks, so it flags the first switch and a return that replays new blocks from the other model, even where the API accepts them. Confirm those with the preserved-thinking probe.